**New content in a chat export after October 8, 2026**

A Claude Enterprise organization that retrieves chats with its existing Compliance Access Key could start seeing chats from the unified Claude experience on October 8, 2026, through the same chat endpoints as before. Getting a Claude Docs document out in Word format became possible on that date as well. Each of the two additions was a beta capability of the Compliance API.